**Q: I avoid changing models mid-session in Claude Code because of the prompt cache. Does toggling `/advisor` cause the same damage?**

It doesn't. Enabling or disabling the advisor, the deprecated tool that lets Claude consult a second model, leaves your main model's prompt cache valid. Unlike switching models, toggling `/advisor` keeps the cached prefix intact. The guidance that the advisor returns becomes part of the transcript and is cached on later turns.

The advisor's side works differently. Its own read of the conversation is not cached, so every advisor call processes the full transcript anew and reuses nothing from earlier calls. A third consultation in a session gets no caching benefit from the first two.